**Q: A coworker told me the MailerLite plugin for Claude can only look up people on my email list and has nothing for adding or removing them. Is that true?**

No, your coworker is mistaken. The MailerLite plugin in the Claude marketplace provides eight subscriber tools, and several of them are named for changes:

- `add_subscriber`
- `get_subscriber`
- `update_subscriber`
- `list_subscribers`
- `get_subscriber_activity`
- `get_subscriber_count`
- `delete_subscriber`
- `forget_subscriber`

Alongside the `get_` and `list_` tools, the set includes `add_subscriber`, `update_subscriber`, `delete_subscriber` and `forget_subscriber`, with the last two listed as separate tools. The plugin also provides one import tool, `get_single_import`. Managing subscribers is one of the uses the MailerLite listing names for the plugin.